The HyperFrames by HeyGen connector, which lets Claude edit video, lists nine tools in the Claude marketplace. Five of them share the prefix `video_edits_`: `video_edits_open_panel`, `video_edits_wait`, `video_edits_apply`, `video_edits_list` and `video_edits_auto`. The remaining four are `video_comments_read`, `video_share_page`, `compose` and `get_project_status`.

```
video_edits_open_panel
video_edits_wait
video_edits_apply
video_edits_list
video_comments_read
video_share_page
compose
get_project_status
video_edits_auto
```